**Q: I believe saving a floor layout in Claude for Manufacturing leaves the rest of the plant profile alone and doesn't need a second approval. True?**

Both points are true. In the save turn, the `daily-production-report` skill writes the layout into the plant profile at `profile_path` as a section with this heading:

```
### Floor layout - <site>
```

Only that section is replaced, and every other line of the profile stays as it was. `mapping_status` is set to `confirmed` only for the rows the user confirmed, with `proposed` or `unmapped` for the rest, and `Layout version` is incremented. The save happens on the user's yes and with a name or role supplied. That yes from the setup turn covers the save, so no further approval is asked.